A customer experience director is planning her roadmap and asks when Zendesk's custom agents would leave early access, and whether big companies were committing real volume to them. At the time of Anthropic's Zendesk case study, general availability of the Claude-powered custom agents was planned for Zendesk's AI Summit in November, and several large customers were getting ready to move much more volume onto them. Abhinay Kathuria, Director of AI/ML at Zendesk, put a number on it: "We have four or five customers who are going to run 20 million tickets through these agents powered by Claude every year." Both the launch timing and the ticket figure were forward-looking statements, not completed results.